Nadia has just started as the only in-house lawyer at a logistics company. She has heard that other lawyers share ready-made skills for Claude, but she has no idea which ones suit her work or where to begin.

The `cold-start-interview` skill in the legal-builder-hub plugin, found in Anthropic's GitHub repository anthropics/claude-for-legal, exists for this moment. It is a practice-profile interview: it asks what kind of lawyer the user is, then recommends a starter pack of community legal skills and installs them. Its own description says it "IS the cold start for the whole ecosystem," meaning it is the point where a new user learns what to install first. Nadia starts it with this command:

```
/legal-builder-hub:cold-start-interview
```

Claude asks about her practice and bases its recommendation on her answers.